Claude Desktop has three surfaces, and Anthropic describes each by the role it serves. Chat is for quick answers and thinking through a problem. Claude Cowork is for the work people would rather hand off. Claude Code is for engineers who want agentic coding without living in a terminal. Anthropic gave these descriptions on June 22, 2026, when all three became available together on AWS, Google Cloud, and Microsoft Foundry.